**No separate process to wait on for HIPAA setup in Claude**

Healthcare providers, health plans, and data processors that want a Claude organization ready for HIPAA no longer have to wait for a separate process before they start. Anthropic makes this claim in the Claude changelog, where it writes that these groups "can get started without waiting on a separate process." The change that makes it possible is self-serve HIPAA configuration, which an eligible admin enables directly.